**Q: I'm new to this. When people at investment firms say they "run evals" on an agent, do they mean tests built from the team's own work?**

That matches how Anthropic's guide "The AI investment firm" uses the word. In the practice it calls "test agents on the team's work," the team builds a test set from its real work for each core process. It then scores the agent against one of two references: a human baseline, such as a record of how long the work takes people and how often they get it right, or a desired output. These scored tests are what the guide calls evals.